Getting from a list of companies to a finished event calendar takes five stages in one of Anthropic's equity-research skills. The work begins by defining the coverage universe, continues with gathering catalysts (upcoming events such as earnings and conferences), and then builds a calendar view. A weekly preview follows, and producing the output comes last. This sequence is the workflow of `catalyst-calendar`, found in the GitHub repository anthropics/financial-services.